**There's no endpoint to read a message thread back, so where does the SDK helper find the history when it recovers from an error?**

From its own memory. The Anthropic SDK helper for message threads (beta, Messages API) keeps the full conversation in your process. When a turn fails with `thread_not_found`, `thread_already_continued` or `thread_continue_in_flight`, it replays once, meaning it resends that whole conversation in a new create request.

Memory is the only place the helper holds that copy. A restart, a redeploy or a crash takes it away, and the server-side thread is no substitute, since it expires 5 minutes after its last request. For a conversation that has to outlive the process, your application must store every message itself.